**Reason `retention_elapsed` on the first record of a transcript**

`retention_elapsed` is a `provenance.reason` meaning that content aged past retention. In a Compliance API transcript of a local session (a Claude Enterprise session run on the user's machine), it appears on a single opening placeholder when the session's earliest calls are older than the retention period. That placeholder has this provenance and an empty `content` array:

```json
{
  "type": "content_unavailable",
  "reason": "retention_elapsed"
}
```

Messages that are still retained follow it. Once every call in the session has aged out, the messages endpoint returns 404 Not Found instead.